**`setMcpServers()` and in-process SDK servers**

`setMcpServers()` in the TypeScript Agent SDK does not restart an in-process SDK server that is already registered, whether through the `mcpServers` option or an earlier call. Naming it keeps the running instance and its timeout. Its policies change only when the call passes a `tools` policy list for it; even an empty list replaces them, and without a list they stay. Running a new instance outside a cloud session takes two calls: omit the server from one, then name it in the next.